**Shrinking a long conversation safely**

*New to this! My Claude Fable 5.1 session is getting huge, so I was going to overwrite the oldest turns with short summaries and keep the recent ones. Good plan?*

There is a better route: let the server do the trimming. The Claude API offers server-side compaction and context editing, and either can cut the conversation down without your code rewriting earlier turns.

Your plan, summarizing older turns in place, is an edit to the history. The API's prefix check lets a thinking block (the model's reasoning from a previous turn) pass only when everything ahead of it is unchanged, so blocks after your summaries would fail. The edit would also invalidate the prompt cache from the changed point onward.